**No duplicate prompts, commands or subagents when a mod's module loads again**

From v2.1.292, a Claude Code mod doesn't submit a prompt, run a command, or start a subagent twice when its module is loaded again, such as after the shared hooks worker thread crashes and gets replaced. The fresh copy runs its `session.start` hook normally, with one exception: a `$.prompt.submit`, `$.command.run`, or `$.agent.spawn` call that was already made hands back its first result and isn't repeated. No action is required. Claude Code reports the event with a line containing `its session.start ran again in a fresh copy`.